**Why Claude Desktop may skip the virtual machine at launch**

Claude Desktop 19.28495.1 or later can start up without downloading or starting Claude's virtual machine, and hold off until it has applied a response from the organization's bootstrap server, the hosted endpoint that delivers each user's configuration. The cause is a mark in the device's saved record, written because the last applied response left the virtual machine unused. One response setting that produces the mark is `desktopHome` with the value `off`.